**`@mcp.tool` in the MCP Python SDK**

`@mcp.tool` is the decorator that turns a Python function into a tool on an MCP server. It takes the function's type hints and its pydantic `Field` descriptions and automatically builds the tool schema that Claude can understand and use. A definition that used to need dozens of lines of schema takes a few lines of decorated Python. This example targets version 1 of the SDK, since the `FastMCP` import fails on version 2:

```python
from mcp.server.fastmcp import FastMCP
from pydantic import Field

mcp = FastMCP("DocumentMCP", log_level="ERROR")

docs = {
    "plan.md": "The plan outlines the steps for the project's implementation."
}

@mcp.tool(
    name="read_doc_contents",
    description="Read the contents of a document and return it as a string."
)
def read_document(
    doc_id: str = Field(description="Id of the document to read")
):
    if doc_id not in docs:
        raise ValueError(f"Doc with id {doc_id} not found")

    return docs[doc_id]
```